**Q: Our organization requires scopes on Atlassian API tokens. How can we still connect Jira and Confluence to Claude Tag, and will the token be live in every channel right away?**

Connect through the Atlassian gateway, `api.atlassian.com`, instead of the **Jira & Confluence** entry. Atlassian accepts tokens with scopes only at that gateway, so the standard entry can't use them.

You add the gateway as a custom connector inside a new bundle, which you create under **Organization settings > Claude Tag > Bundles**. The token won't be live right away. A new bundle applies nowhere until you add places to it, meaning the workspaces or channels where it should apply. No channel can use the token until you make that choice.